**Q: The TypeScript MCP client example sets max tokens to 10000. That looks huge for short chat answers. I never turned thinking on, so can't I cut it way down?**

Be careful, because the limit covers more than the visible answer. The TypeScript "Build an MCP client" tutorial for the Model Context Protocol (MCP) uses these constants:

```typescript
const ANTHROPIC_MODEL = "claude-haiku-5-5";
const MAX_TOKENS = 10000;
```

The model `claude-haiku-5-5` thinks adaptively unless told otherwise, so thinking can happen even though you never enabled it. The `max_tokens` parameter caps thinking plus the reply together, and the value has to leave room for both. If you pick a different number, size it for the thinking and the reply combined, and not for the reply alone.